Office agents, including Claude for Outlook, are among the things a customer-managed encryption key (CMEK) encrypts on Claude Enterprise. Chat attachments and project attachments are covered too. Backups and snapshots inherit the customer's key. Security posture attestations receive partial coverage: the key encrypts the comments on an attestation and not the rest of it.